`client.getMediaStream()` in the Zoom Video SDK for Web returns the stream object on which methods such as `startVideo()` and `startAudio()` are called. It must be called only after `client.join()` completes. An earlier call returns undefined, and the Zoom plugin's `video-sdk/web` skill for Claude labels this ordering critical.

```javascript
await client.join(topic, signature, userName, password);
const stream = client.getMediaStream();
```